**`was stopped after 10 seconds`**

`was stopped after 10 seconds` in a `sessionStatusLine` entry of `main.log` means that the status line program in Claude Desktop on third-party (3P) hit its time limit. That program prints the line of organization text above the message box, and the line disappears when a run takes too long. The entry doesn't always call for action: if the line appears after a later turn ends or after the app regains focus, nothing needs fixing.